"Advice for submitting vulnerability reports to others" is a part of Anthropic's post "Preparing your security program for AI-accelerated offense" aimed at anyone who scans dependencies, open-source projects or vendor products and reports findings upstream. Anthropic says the quality of those reports determines whether anyone acts on them. Open-source maintainers are already receiving large volumes of low-quality automated reports, and many have started ignoring anything that looks AI-generated. Adding volume without adding signal makes the problem worse for everyone, including the reporter.